**Audit log events for Claude Code server-managed settings**

Audit log events record changes made to Claude Code server-managed settings, the configuration that organization Owners on Claude for Teams and Claude for Enterprise plans define centrally in the claude.ai console. These events can be retrieved in two ways: through the compliance API or through audit log export. An organization that wants access to them contacts its Anthropic account team.